Before a three-day offsite at a lakeside lodge, a developer at a sheet-music app company checks which Claude tools will work there. The company's Claude Enterprise organization admits only its office network.

That restriction is the Claude Enterprise IP allowlist (beta). From an unlisted address, the team loses access to the organization in:

- Claude in a browser, the desktop apps, and the mobile apps
- Claude in Chrome, the Office add-ins, Cowork, and Remote Tools
- Claude Code, when they sign in with their Claude account

Connectors and artifacts in those apps are blocked as well, with one exception: artifacts that a user shared outside the organization. Claude Design, Claude in Slack, and Claude Academy aren't covered by the allowlist. For the covered apps, the team needs to connect through a listed network, or an owner can add the lodge's public address.